A designer at an education company dreads intake forms that open with a wall of fields. She is about to ask Claude for a feature spec and wants to know what she should have ready and how she will be asked for it.

In the context-gathering step of the write-spec skill, part of Anthropic's product-management plugin, Claude is told to ask about five things: the user problem (what it is and who experiences it), the target users, the success metrics ("How will we know this worked?"), the constraints (technical, timeline, regulatory requirements, dependencies) and prior art, meaning earlier attempts or existing solutions.

The skill also sets the manner: "Be conversational — do not dump all questions at once." Claude is to ask the most important questions first and fill in gaps as the conversation goes on.